**Does a non-matching call still run a server tool?**

In general it doesn't: on Claude Platform, a call that fails to fit its schema will not cause the server tool to run, provided that the tool is strict. Strict here refers to strict tool use, enabled with `strict: true`. Only a matching call triggers such a tool. One tool falls outside this behavior, and that tool is code execution.